Incompatible core banking platforms from different vendors, departmental data silos that need cross-system orchestration, legacy mainframes, and the real-time synchronization that time-sensitive trading decisions require are common obstacles to connecting AI agents in finance. Behind them are core banking systems that are typically decades old and were not built for real-time AI integration. Anthropic gave this account on October 30, 2025 in "Building AI agents for financial services".